Luis, a financial analyst, has Claude check dozens of figures against source spreadsheets. By the end his session is crowded with quotations and partial findings, when all he wanted was the finished table.

A Claude Code dynamic workflow keeps that material out of the conversation. Claude writes a JavaScript script that spawns subagents and holds their results in script variables. What comes back to the session that launched the workflow is whatever the script returns:

```javascript
return {...}
```

In a fact-check workflow, every verdict and quoted source line stays in those variables, and only the final compiled report reaches the launching session, so Claude's context stays clean. Luis can steer this from his prompt with a line such as "Return this report as the workflow result." Evidence he wants to see should be part of that report.